One way of skipping cells in a Claude cost search needs no belief about quality, and the other does. When a tier clears the eval's quality floor at some effort, its higher-effort settings cost more and cannot win, whether or not they would also clear the floor. When a tier misses the floor at some effort, writing off the smaller tiers at that effort means assuming they do no better. In the model × effort cost walk, the first is the row-drop after a pass, and the second relies on tier monotonicity.